**Zoom Contact Center Campaign SDK events**

The Campaign SDK of Zoom Contact Center has six events, according to the Contact Center Web Reference Map in the Zoom plugin for Claude, which is kept in Anthropic's knowledge-work-plugins repository. Four are single words: `open`, `close`, `show` and `hide`. The remaining two concern engagements and are written with an underscore: `engagement_started` and `engagement_ended`. The map lists these events separately from the Campaign SDK methods.

```
open
close
show
hide
engagement_started
engagement_ended
```